**Choosing an Ultralytics model family and size**

Selecting an Ultralytics model involves a family and a size, among other choices. The families include YOLO26, YOLO11 and YOLOv8, along with YOLO-World, YOLOE, RT-DETR, YOLO-NAS, and SAM, SAM2 and FastSAM. Sizes are labeled n, s, m, l and x. When that choice or comparison is made in Ultralytics Platform or in code, the relevant skill in the Ultralytics YOLO plugin on the Claude marketplace is `yolo-models`.